**Questions about what a Claude Code mod gets on screen**

A mod is a Claude Code plugin that can add to the interface through a `ui.render` hook, which returns a tree of elements such as `Box` and `Button`.

*My button reads one way in the Desktop app and another way in VS Code. Is that a bug?*

No. For a `Button` that has a `children` prop, the Desktop app draws the children, and the VS Code extension draws `label` instead. A button with `children: 'Go'` and `label: 'Run the tests'` reads "Go" on Desktop and "Run the tests" in VS Code. Leave `label` out and it defaults to the text inside the children.

*Can a button's children be more than one string?*

They can, on Claude Code v2.1.295 or later. That version is the minimum for any `Button` whose children are something other than a single string.

*Why isn't my tree drawn at all?*

Hooks and mods API calls run under time and size limits, so check both kinds. On the size side there are limits on nesting, on elements, on `Raster` cells, and on `Image` bytes, and a tree over any of them isn't drawn. On the time side, a hook that runs past a time limit is skipped by Claude Code.

*The tree appears, but one frame is missing. Is that a limit too?*

Look at the prop first. A `Box` draws with no border when `borderStyle` holds a name outside the valid set, and `'rounded'` in place of `'round'` is an example.